A data analyst chats in Claude Desktop all day and keeps switching to a terminal whenever she needs Claude Code's tools. She would like those tools reachable from Claude Desktop itself. Claude Code can run as an MCP (Model Context Protocol) server through `claude mcp serve`, and Claude Desktop can connect to it as a client. She adds this configuration to `claude_desktop_config.json`:

```json
{
  "mcpServers": {
    "claude-code": {
      "type": "stdio",
      "command": "claude",
      "args": ["mcp", "serve"],
      "env": {}
    }
  }
}
```

The entry names the server `claude-code`, uses the `stdio` type, and runs the `claude` command with the arguments `mcp` and `serve`. The server only exposes Claude Code's tools; confirming individual tool calls with the user is the client's responsibility. If `spawn claude ENOENT` appears, `command` needs the executable's full path.